An industrial engineer's plant has tidy rectangular cells and one L-shaped assembly area, and she needs to know how areas like these get recorded on the saved map. In the floor layout contract of Anthropic's claude-for-manufacturing plugin, the required `Zones` header line lists each area as `Name (x,y,w,h)`, with areas separated by `;`. The worked example has four:

```
- **Zones:** Cell A (0.03,0.06,0.44,0.40); Cell B (0.53,0.06,0.44,0.40); Cell C (0.03,0.54,0.44,0.40); Cell D (0.53,0.54,0.44,0.40)
```

An irregular zone can add optional outline points after its box, in this form:

```
Name (x,y,w,h) [x1,y1 x2,y2 ...]
```

If a zone has no outline points, the `daily-production-report` skill draws its box. Each machine row's `Zone` value must be one of the zones named on this line.